A dental-lab scheduling tool runs on a Windows server in the back office. Its developer wants the Claude agent to keep notes from one session to the next while executing tools on that machine.

In Managed Agents (beta), notes like these fit a memory store, whose contents Anthropic stores, copies into a self-hosted sandbox for the session and syncs back. The obstacle is the operating system. Memory stores in a self-hosted sandbox need a POSIX host, meaning Linux or macOS. Windows is not supported, because the worker opens memory files with `O_NOFOLLOW`.

The host also needs a writable `/mnt/memory`, since each store appears at `/mnt/memory/<store-name>/`. The fix is to run the SDK's `EnvironmentWorker` on Linux or macOS with that directory writable. The `ant` CLI worker is not a substitute, as it does not mount memory stores.